**New entry or reused entry: which counter moves**

Imagine a long manual placed ahead of the cache breakpoint in two consecutive Claude API requests that use prompt caching. On the first call nothing is stored yet, so the manual's tokens are written into a new entry; that write is counted in `cache_creation_input_tokens`. On the second call, assuming the prefix is identical and the entry is still alive, the same tokens are fetched from the cache, and that read shows up in `cache_read_input_tokens`.